**A draft that reads like the team's own, with weak spots marked**

Agency strategist Léon likes the competitor scoring he gets from Claude Cowork, but he rewrites each draft to fit the layout and tone his clients expect. He also checks every line with equal care because he can't tell which findings are shaky.

Two small changes improve a heuristic audit draft in Claude Cowork. First, Léon drops an example he likes, such as a past teardown, into the working folder that Claude reads from. Claude matches its structure and voice. Second, he adds this sentence to his audit prompt:

```
flag anything you're not confident about
```

The flags show him where to look first when he reviews the draft, so his checking can begin with the findings Claude is least sure of.